**Exam question with a model answer: blank rows in a grouped report**

*Question.* A Usage and Cost Analytics API report (beta, header `analytics-usage-cost-2026-08-24`) is grouped by both project and project tag. A colleague claims: "Our chats and sessions all have a tag or a project, so any blank is a bug." Assess the claim.

*Model answer.* The claim is wrong. Tagging a chat or session doesn't place its usage in a project, so usage outside a project still shows no project ID. A session that has a project can also contribute to such rows, because some usage had no project assigned at the moment it occurred.

Four more sources feed the rows without a project ID:

1. Products that don't record a project.
2. Most usage dating from before the organization could report by project.
3. Some Claude Code or Cowork usage on a person's own computer, for a project that person can't open. It may be deleted, outside the organization or someone else's private project.
4. A portion of the cost of every claude.ai Research run. The messages of the chat itself remain under the chat's project.

A blank tag beside a real project ID means something else: the project had no value for that tag when the usage happened. An upgraded project whose tags weren't copied is one example. Filtering for usage with no value lists just the rows that lack a tag value. After a recent tag change, a report may show the earlier value or nothing, and it should be checked again later.

*Marking note.* Full credit requires keeping "some", "most" and "part" where they apply.